**Q: Our legal, finance and HR people are all competent. Why would Anthropic's employment-legal plugin need a whole skill for hiring in other countries?**

The international-expansion skill in the employment-legal plugin of claude-for-legal gives its own reason: international hiring gets handled sloppily at scaleups because nobody owns the full picture. In its account, each function knows part of the problem and misses another part. Legal knows the employment-law questions but not the questions about permanent establishment (PE) risk, which is the risk of creating a taxable presence in a country. Finance knows the cost model but not the employee-representation triggers. HR knows the comp benchmarks but not the Day 1 compliance requirements.